**Can one handler cover the Compliance API retention overrides 503 on every local session endpoint?**

It needs two branches, since the fix depends on the endpoint.

On the list endpoint, the message says `for this page`. Either start the listing again later without the `page` parameter, or shrink the `created_at` window until the request succeeds and export the range you left out separately on a later run.

On the retrieve and messages endpoints, it says `for this session`. Skip that session ID, finish the rest of the export, and try the session again on a later run. Restart its messages walk without `page`, because those cursors expire 24 hours after the walk's first page.

Neither branch should hold a walk open, as the condition can last for an extended period.